`browser_captcha_attempts_enabled` identifies one kind of entry in the `updates` array of a `ClaudeOrganizationSettingsUpdated` activity, which the Claude Compliance API returns from `GET /v1/compliance/activities`. The entry logs a change to the organization setting that lets members have Claude try to get through websites' CAPTCHAs and other human checks in its browsers. Both `current_value` and `previous_value` take a boolean or null. If `previous_value` is null, the setting had not been set for the organization before the change, so the default applied.